# Decision guide: adapting `/create-docker-mcp-tunnel` to your machine

The `/create-docker-mcp-tunnel` command, from the mcp-tunnels plugin, stands up an Anthropic MCP tunnel with Docker Compose so that Claude can call a private MCP server. Several choices depend on the environment.

**Which Compose do you have?** Docker and Docker Compose are required. If `docker compose` (v2) is missing but `docker-compose` (v1) is installed, the command tells Claude to use v1 and let you know.

**Which OpenSSL do you have?** Version 1.1.1 or later is needed, because the certificate commands use `-addext`. You do not need 3.0. The server certificate is signed with `-extfile` rather than `-copy_extensions`, which exists only in OpenSSL 3.0+, so the commands still run on 1.1.x, and `-extfile` also supplies the `AuthorityKeyIdentifier` that mcp-proxy, Anthropic's proxy, requires.

**Are you on Windows?** The certificate commands are written for Linux and macOS. The MCP tunnels quickstart has a Windows PowerShell version, and Claude is instructed to offer it.

**Where does the token go?** It never goes in the chat. The token authenticates the tunnel's outbound connection, so Claude asks only for the Domain. You can paste the token into the deployment directory's `.env` file, or run this in the shell that will run Compose:

```bash
export TUNNEL_TOKEN='eyJ...'
```

The `.env` file lasts across reboots; the export does not.

**Do you already have an MCP server?** If so, the stack is mcp-proxy and the cloudflared tunnel agent. If not, it also includes hello-mcp, a sample FastMCP server. Either way, the routed server is reached at `https://<subdomain>.<tunnel-domain>/<path>`, with no public port listening.